Prompt caching on the Claude Platform lets a developer give Claude background knowledge and examples. For long prompts, Anthropic says it reduces costs by up to approximately 97% and latency by approximately 60%. Cache reads and cache writes have their own prices, which differ from model to model, and the listed prices reflect a 5-minute TTL (time to live).